After a system prompt is improved through an agent update, Claude Managed Agents holds a new version of that agent. An application that wants each newly created session to run on the latest version doesn't have to track version numbers. It passes the agent's ID alone, a form called the string shorthand. In Python:

```python
session = client.beta.sessions.create(agent=agent.id, environment_id=environment_id)
```

Running on one particular version takes the object form with an explicit `version` instead.